The **Allowed workspace folders** list in Claude for Government, which sets the folders members can pick as Claude Desktop project folders, needs to account for both Windows and Mac. When it holds only Windows entries, Mac users are left with no allowed folder. Administrators should include a Mac path as well, or a path that starts with `~`. That character stands for each member's home folder on both operating systems, as in `~/ClaudeWork`.